**Q: Checking before I connect anything: Motley AI leaves the data in our databases unchanged, right?**

Right, according to the Motley AI listing in the Claude marketplace. The listing states that Motley does not change the data in an organization's databases, and that it reads only the data sources the organization connects. What users can edit is the semantic layer, the shared metric definitions, dimensions and table relationships that Motley gives Claude over the connected database. Editing those semantic definitions requires the editor role.